**Q: As I remember it, one typo in our remote-managed settings for Claude Code throws out every policy we push, with no warning. Do we still need to worry about that?**

That was the earlier behavior, and Claude Code 2.1.169 (June 8, 2026) changed it. Before that release, remote-managed settings with an invalid entry had the whole payload silently dropped. After the change, the remaining valid policies are applied and the validation error is surfaced, so a single bad entry no longer takes the good ones with it and you can see that something is wrong. You still need to fix the invalid entry, because only the valid policies take effect.